**Where templates, types and logs live**

To add a template for a one-click Action to the Claude Agent SDK email-agent demo, place a TypeScript file in `agent/custom_scripts/actions/`; example names are `forward-bugs-to-engineering.ts` and `archive-old-newsletters.ts`. To look up the interfaces that templates share, open `agent/custom_scripts/types.ts`. To review past executions, read the JSONL logs kept in `agent/custom_scripts/.logs/actions/`.